A café owner asks for a monthly view of sales and "labor percent." His bookkeeper might divide wages by revenue, while he might be picturing wages as a share of everything he spends, and "monthly" could mean more than one window.

Anthropic's Small Business plugin addresses both traps in its report-builder skill, which names two questions worth asking almost every time. The first is which period each run covers: calendar month, trailing 30 days, or month-to-date. The second is whether a number like "labor percent" is measured against revenue or against total costs. Claude otherwise infers what it can, but these two are worth the interruption. The skill explains that getting them wrong "produces a report that looks right and is quietly wrong, which is worse than asking."